**Is the Singularity cache location for Nextflow set through an environment variable? That's how I understood the bio-research plugin's instructions.**

Yes, and the variable is NXF_SINGULARITY_CACHEDIR. In Anthropic's bio-research plugin, the installation guide of the nextflow-development skill configures it like this:

```bash
export NXF_SINGULARITY_CACHEDIR="$HOME/.singularity/cache"
mkdir -p $NXF_SINGULARITY_CACHEDIR
echo 'export NXF_SINGULARITY_CACHEDIR="$HOME/.singularity/cache"' >> ~/.bashrc
```

The first command sets the cache directory to `.singularity/cache` inside your home folder. The second creates that directory. The third appends the same export line to `~/.bashrc`, the bash startup file. These steps are part of the guide's Singularity setup for HPC systems.